If a Claude Enterprise member still has a surface, model or connector that an organization-defined permission set was meant to withhold, check which role the member holds. Anyone on a built-in role retains everything enabled across the organization. Tailored settings for capabilities, models, connectors and admin permissions only take hold once the member's role is switched, manually or via the identity provider's role mapping, to Custom.